The MCP tunnels feature is currently unavailable on Claude Platform on AWS, the Claude service that Anthropic operates and customers access with their AWS accounts. The practical consequence concerns where a Model Context Protocol (MCP) server is reachable: the platform supports only MCP servers that are exposed over the public internet. A server that lacks public exposure falls outside what Claude Platform on AWS supports for now.